**Installing the scvi-tools skill in Claude Code**

The `scvi-tools` skill, also called the scVI-Tools skill bundle, is installed in Claude Code from a ZIP file. The user downloads the ZIP and, on their own computer, unzips it into a new folder named `scvi-tools` inside `~/.claude/skills/`. After unzipping, the skill's `SKILL.md` file should be at this path:

```
~/.claude/skills/scvi-tools/SKILL.md
```

The skill adds deep learning-based single-cell analysis to Claude.